The policy exception for Anthropic's AWS account is a conditional first step in setting up EFS customer-owned storage on Amazon S3 (Enterprise Frontier Safeguards, in beta). It lets Anthropic reach your bucket, and it is required only where a resource control policy (RCP) denies AWS STS actions to principals outside your AWS organization. Omit it under such a policy and **Test setup** in the Claude Console fails at the IAM roles, showing several failed checks. Request it early, because the change often belongs to another team.